**Does each step of a round need its own subagent?**

No. Editing a Claude-powered app, recording the edit in `vN/change.*` and rebuilding `report.html` with the full or lite report builder are all short tasks, so `/claude-api hillclimb` keeps them in the main session. The first two happen before the runner is launched, and the report follows verification of the results. A single subagent has a place in the loop, and it can be spawned when useful while the eval is running: the analyzer.